The signal for executing a tool call from a Claude Messages API stream is a stop reason of `tool_use`; with any other stop reason, the call should not be run. Code should also be ready for a `tool_use` block that never receives its `content_block_stop` event. Such a block stays open, and nothing follows it in the way of further content blocks. This behavior, along with input that may land in one piece at the very end of the call, applies to strict tool calls.